**`workspace.current_dir` in Claude Code status line scripts**

`workspace.current_dir` is the field in Claude Code's status line JSON input that holds the current directory. Taking its last path segment yields the folder name. Bash uses `${DIR##*/}`, Python uses `os.path.basename(data['workspace']['current_dir'])`, and Node.js uses `path.basename(data.workspace.current_dir)`, where `data` is the parsed JSON from stdin. A complete Bash version looks like this:

```bash
#!/bin/bash
input=$(cat)
DIR=$(echo "$input" | jq -r '.workspace.current_dir')
echo "📁 ${DIR##*/}"
```